After an acquisition, a logistics-software group owns two Claude accounts: a Claude Console organization that powers its routing product and a Claude Enterprise organization for employees. A data engineer has to chart tokens and cost for both and would rather not write two different integrations.

The Usage and Cost Analytics API reports on both organization types. It launched in beta on October 29, 2026, and requests carry the `analytics-usage-cost-2026-08-24` beta header. Two endpoints supply the data:

- `/v1/organizations/analytics/usage` for token usage
- `/v1/organizations/analytics/cost` for cost

Results can be filtered and grouped by dimensions such as model, workspace, API key, and the user or service account behind each request. The engineer might group the routing product's cost by model and API key, and group employee usage by user.